**Sending a custom header with every Claude API call**

*All of our requests have to carry `anthropic-workspace-id`. Is there one place in the C# SDK where I can set that, so I'm not touching each call?*

Yes: `ClientOptions.ExtraHeaders`. It takes header names and values, and the Claude C# SDK attaches them to every request made by that client. Pass the options to the `AnthropicClient` constructor:

```csharp
using System.Collections.Generic;
using Anthropic;
using Anthropic.Core;

AnthropicClient client = new(new ClientOptions
{
    ExtraHeaders = new Dictionary<string, string> { ["anthropic-workspace-id"] = "wrkspc_..." },
});
```

Keep the `using Anthropic.Core;` line in the program, and replace `wrkspc_...` with your workspace id. Calls such as `client.Messages.Create` then carry the header with no per-call code.